The initiating-coverage skill in Anthropic's anthropics/financial-services repository assigns page ranges to the parts of the equity research report assembled in Task 5. Page 1 holds the Investment Summary. Investment Thesis & Risks takes pages 2-5. The background material on the company, titled "Company 101", fills pages 6-17, and Financial Analysis follows on pages 18-30.